Lowercase the scheme, lowercase the host, drop a default port, drop trailing slashes. Claude Managed Agents (beta) performs these steps on two URLs before deciding whether a stored credential belongs to a Model Context Protocol (MCP) server. As a result, `HTTPS://Docs.Example.com/mcp/` and `https://docs.example.com/mcp` are treated as one server. The first of the two URLs is the `url` that the agent declares in `mcp_servers`. The second comes from the credential in the session's vault, in the field `mcp_server_url`.